The integrator prompt is a file at `clinical-trial-forecast/prompts/integrator.md` in Anthropic's GitHub repository anthropics/life-sciences. It belongs to the Clinical Trial Forecast skill, which estimates the probability that a registered clinical trial meets its goal. The prompt assigns an agent to maintain the evolving synthesis for a single report section. It is a template, and its opening line leaves the details as placeholders:

```
You maintain the evolving synthesis for ONE report section of a {{report_kind}} on "{{indication}}" (goal: {{goal}}): section "{{section_title}}" — question: {{section_question}}.
```